**`forceRemoveDeletedPlugins` in a Claude Code `marketplace.json`**

`forceRemoveDeletedPlugins` is an optional top-level boolean in `marketplace.json`, the file that defines a Claude Code plugin marketplace. When it's `true`, a plugin that the maintainer takes out of the `plugins` array is uninstalled on users' machines. The behavior has exceptions, so the flag doesn't guarantee removal in every case. It applies to the marketplace as a whole and sits beside `name`, `owner`, and `plugins`.

```json
"forceRemoveDeletedPlugins": true
```